**owner_user_id and user in List Code Artifacts**

`owner_user_id` and `user` both describe an Artifact's owner in the response of List Code Artifacts (`GET /v1/compliance/apps/code/artifacts`), an endpoint of Anthropic's Compliance API. The first is the bare identifier, and the second is an object with `id` and `email_address`. The sample response uses tagged IDs prefixed with `user_`:

```json
"owner_user_id": "user_01WxYzAbCdEfGhJkMnPqRsTu",
"user": {
  "id": "user_01WxYzAbCdEfGhJkMnPqRsTu",
  "email_address": "jane.doe@example.com"
}
```

Both fields are null for an Artifact published by an agent session. Once set, `owner_user_id` survives deletion of the owner's account, while `user` becomes null.